**Can `content` on a system message be empty, or hold several blocks?**

*Managed Agents, C#. I build the system context from a list of strings. Sometimes the list has forty entries, sometimes none. Will both go through?*

Forty entries fit; zero is outside the accepted range. In Claude Managed Agents (beta), the `content` field of a `system.message` event accepts from 1 to 1,000 text items. The C# and Go SDKs name the field `Content`. Each item has the shape `{"type": "text", "text": "..."}`.

So skip sending the event when your list is empty, and keep any single event at or below 1,000 items. The event, which appends system-level context to a running session, also requires an agent whose primary model supports mid-conversation system messages.